**`display: "summarized"` versus `display: "omitted"` in a stream**

The thinking `display` value decides what `thinking_delta` events contain when the Claude Messages API streams a `thinking` block. Under `"summarized"`, the `thinking` field carries a summary of Claude's thinking:

```json
{
  "type": "content_block_delta",
  "index": 0,
  "delta": {
    "type": "thinking_delta",
    "thinking": "Let me solve this step by step..."
  }
}
```

Under `"omitted"`, the events still arrive. Every `thinking` block streams at least one of them, and each has an empty `thinking` string.